**Do I have to implement bash and file tools myself for a self-hosted managed agent in Go? And are they safe to run on a bare machine?**

The Anthropic Go SDK ships them in `github.com/anthropics/anthropic-sdk-go/v2/tools/agenttoolset`. That package holds the standard `agent_toolset_20260401` tools (`bash`, `read`, `write`, `edit`, `glob`, `grep`), the `AgentToolContext` for the workdir and skills, and the skill-download helper.

```go
tools := agenttoolset.BetaAgentToolset20260401(env)
```

The result is a plain `[]anthropic.BetaTool`, so you can filter it or extend it with your own tools.

Safety differs by tool. The file tools are confined to the workdir, are symlink-aware, and are safe without a sandbox. `bash` is unrestricted and should run inside a sandbox.